**Restricting history import in Claude Desktop to chosen Claude.ai organizations**

To let users import history only from specific Claude.ai organizations, an administrator lists those organizations' IDs in Claude Desktop's managed configuration. Import then works solely through a Claude.ai sign-in to one of them: personal accounts and unlisted organizations are refused, and import from a file or from the computer's earlier sessions is switched off. The list enables nothing on its own, and `automatic3pImport` is not affected. Releases before v2.26454.0 (2026-10-06), which introduced the option, disregard the list and keep allowing every import they allowed before. The value is `allowedOrganizationUuids`, set within `claudeAiImport`.